Rebuilding an AI-built workflow is a task Prophecy says data teams and IT can skip. In the company's description, their role becomes reviewing and approving the workflow, which has open code in Git behind it. Prophecy presents this as a benefit of Prophecy DataGPT, the plugin it offers for Claude.